# Annotated session: from a model list to a signed request for Claude Opus 5.6 on Amazon Bedrock

The session starts with Boto3, AWS's Python SDK, to learn which Claude models Amazon Bedrock offers:

```python
import boto3

bedrock = boto3.client(service_name="bedrock")
response = bedrock.list_foundation_models(byProvider="anthropic")

for summary in response["modelSummaries"]:
    print(summary["modelId"])
```

The printed values are base model IDs, such as `anthropic.claude-opus-5-6`. In most AWS regions a base ID alone fails with an HTTP 400 error, so the request below adds the routing prefix `global.` to form an inference profile ID.

The developer pauses here, because Claude Opus 5.6 is a Covered Model: it needs 30-day data retention unless the account qualifies for zero data retention. That requirement must be met before the call. With it confirmed, the session moves to cURL and the `bedrock-runtime` endpoint:

```bash
eval "$(aws configure export-credentials --format env)"

curl https://bedrock-runtime.us-west-2.amazonaws.com/model/global.anthropic.claude-opus-5-6/invoke \
  --aws-sigv4 "aws:amz:us-west-2:bedrock" \
  -u "$AWS_ACCESS_KEY_ID:$AWS_SECRET_ACCESS_KEY" \
  -H "x-amz-security-token: $AWS_SESSION_TOKEN" \
  -H "content-type: application/json" \
  -d '{
    "anthropic_version": "bedrock-2023-05-31",
    "max_tokens": 1024,
    "messages": [{"role": "user", "content": "Hello, world"}]
  }'
```

* The `eval` line fills the credential variables from the AWS CLI configuration.
* `--aws-sigv4`, `-u` and the `x-amz-security-token` header use those variables to sign the request.
* The model appears in the URL path, while the API version travels in the JSON body beside `max_tokens` and `messages`.

This ID has no colon. A model ID that does contain one calls for cURL 8.9.0 or later, which signs such a path correctly.